Claude Tag is Claude running in Slack channels with the team's access, meaning service-account credentials that an admin sets per channel. With a person's approval, it can add that person's personal connectors for their own tasks. Everyone in the channel sees the work. Among Anthropic's ways of working with Claude on real tasks, Claude Tag is the one for shared work the team should see and steer, whereas Cowork and Claude Code show their work only to the individual user.